Suppose a scheduled inventory job for a Claude Enterprise organization asks only for plugins created after its last run. It can miss some, since a plugin might enter the listing with a creation time earlier than that run. For this reason the `created_at[gt]` filter of the Plugins API should not drive change detection. Have the job request the complete result of `GET /v1/organizations/plugins` each time and compare each plugin's `id` against the set it saved on the previous run.